The advisor tool on Claude Platform pairs two models: an executor, which uses the tool, and an advisor, which is chosen by the advisor's `model` setting. When Claude Fable 5.2 is the executor, that setting must be `claude-fable-5-2` or `claude-mythos-5-2`, since a Claude Fable 5.2 executor needs a Claude Fable 5.2 or Claude Mythos 5.2 advisor. Claude Mythos 5.2 is available only to organizations verified through Anthropic's verification programs.